**When I register a Claude organization webhook endpoint, will I be notified about user profiles that were already restricted or banned?**

No. If an enforcement action (a restriction or ban) opened before you registered the endpoint, or before Anthropic turned on event delivery for your organization, you don't get a `user_profile.enforcement_action_opened` event for it. The action still appears on the profile, so you can find it by listing your user profiles with these filters:

```
enforcement_status[]=restricted
enforcement_status[]=banned
```

Leave `user-profiles-2026-09-04` and earlier user profiles betas out of the `anthropic-beta` header, because the filter returns a `400` with them. Organization webhooks are in beta on the Claude API (header `webhooks-2026-10-07`), and delivery of user profile events isn't live, so Anthropic doesn't send them.